**Q: Claude just extended my spreadsheet model. How do I keep track of what's different, in case someone questions it later?**

Ask Claude for a changelog as a follow-up in the same conversation. A record of what changed makes future handoffs cleaner and protects you if questions come up. It should cover what was added, which formulas were extended, and which assumptions are new. Claude Academy suggests this wording:

> Can you create a summary of every change made to this file? List what was added, what formulas were extended, and what assumptions I should call out as new.

The request is useful any time you extend or modify a model.